To warn writers before a session grows too long, a grant-writing assistant adds up the visible words in the chat. The meter reads half full, yet the input counts reported by the Claude API are much higher.

The meter overlooks thinking, the reasoning that Claude does before it answers. Thinking takes up room in the context window, and each Claude model has its own rule for which thinking blocks from earlier turns it keeps. A block that stays counts as input at the length of the full thinking, not of its summary. A block that the API strips or drops isn't billed.

The developer should find out the rule for the model in use and read `usage.input_tokens` instead of counting words. Thinking block clearing can remove blocks from earlier turns, but Claude loses that reasoning and the prompt cache misses from the first cleared block.